A legal team that already has its own format for AI impact assessments gets that format back instead of a generic one. The team's seed structure is stored in `~/.claude/plugins/config/claude-for-legal/ai-governance-legal/CLAUDE.md`, and Claude is told to write from it. When nothing was captured there, a default template built into the skill serves as the fallback. This order of preference is set in Step 4 ("Write the assessment") of aia-generation, a skill in the ai-governance-legal plugin from anthropics/claude-for-legal on GitHub.